**Question:** I'm adding a new aggregator and some Microsoft.Extensions.AI adapter options to the Anthropic C# SDK. Can I design them however I like?

**Answer:** The SDK's style notes ask new sibling code to follow the existing shape. They give these patterns, where MEAI stands for Microsoft.Extensions.AI:

- Aggregators get a `CollectAsync` extension, like `SseAggregatorExtensions`.
- MEAI passthroughs use `AdditionalProperties[nameof(Tool.X)]`.
- Per-content options use keys prefixed with `anthropic:`, as `WithCacheControl` does.
- MEAI values go through `AIJsonUtilities.DefaultOptions.GetTypeInfo(...)` rather than reflection-based serialization.

According to the same notes, "How do we already do this elsewhere?" is usually the first review question.